**Q: Which of my systems will `/scaffold-commerce-agent` ask about, and what if I don't have one of them at all?**

The interview in this commerce-builder command asks about one system per backend method. A shopping agent covers catalog and search, cart, orders, profile, policy content, and fulfillment. A merchant agent covers metrics, listings, inventory and order issues, pricing, and campaigns.

You mark each as live, sandbox, not wired yet, or absent. Not wired yet is the default. Absent is for a system the business doesn't have: a referral surface has no cart, and a venue has no restocks. If what you have is a data export, the backend becomes fixture-backed.